**Q: My cold emails always start with "I wanted to reach out" and feel limp. What does the Brand Voice plugin's example do differently?**

The cold outreach example in before-after-examples.md, a reference file in Tribe AI's Brand Voice plugin for Claude Cowork, rewrites that kind of email for a fictional B2B SaaS company. Its annotations credit three voice attributes. The rewrite is Confident because it leads with a bold claim and specific data instead of the hedge "I think our product could be". It is Data-driven because concrete numbers (23%, 18%, $12M, all illustrative) replace the vague "more productive". And it is Direct because it gets to the point immediately, dropping "I wanted to reach out". The subject line changes too, from "Quick question about your sales process" to "[Company] is leaving pipeline on the table".